**The version-control connector for intent.md**

A connector to the version-control system (GitHub, for example) lets Claude commit Markdown files on a contributor's behalf from claude.ai or Cowork. In Anthropic's AI-native SDLC playbook, this is how contributors without Git experience submit `intent.md`, the proto-spec that starts development, without using Git directly. It applies once the repository that holds intent files exists.